`service_tier`, `metadata`, `stream`, `stop_sequences` and `max_tokens` are per-turn fields in a message thread (beta) on the Claude Messages API: the create request and each continue request may set them differently. The same freedom covers any other field that is neither create-only (`system`, `tools`) nor fixed for the thread's life (`model`, `thinking`, `tool_choice` and the like). `fallbacks` is the exception, since it is an edge case that this general rule does not settle.